**Q: I'm new to Key Vault. When I make the key that Claude will use, which operations and tags should it have?**

Limit it to `wrapKey` and `unwrapKey`, and tag it with your Anthropic organization ID. This Azure CLI command does both while creating a 256-bit AES customer-managed encryption key (CMEK), which needs a Premium vault:

```bash
az keyvault key create \
  --vault-name <your-vault-name> \
  --name <your-key-name> \
  --kty oct-HSM --size 256 \
  --ops wrapKey unwrapKey \
  --tags anthropic-org-<ORGANIZATION_UUID>=true
```

Replace `<ORGANIZATION_UUID>` with the organization's UUID in lowercase, without the `org_` prefix. For `<your-key-name>`, pick a name that no other key in the vault uses; a reused name adds a new version to the existing key.